**Continuing a stored Agent SDK session**

Picking up an earlier conversation whose transcript is in S3, Redis or Postgres looks identical for all three reference `SessionStore` adapters of the Claude Agent SDK for TypeScript. The caller gives `query()` two options together: the store instance and the previous session's ID. The store goes in `sessionStore`, and the ID goes in `resume`:

```typescript
query({
  prompt: 'Continue where we left off',
  options: { sessionStore: store, resume: 'previous-session-id' },
})
```

Here `store` is whichever reference adapter was copied into the project, as none is published to npm.